The owner of a regional coffee roastery is thinking about selling canned cold brew and needs to understand who already competes in that market. One search will not settle the question, and he wants to see where each claim comes from. The Keenable plugin, listed in the Claude marketplace, includes a skill for this kind of job called keenable-deep-research. According to the listing, it runs multi-source web research with Keenable and synthesizes a cited answer, so findings from several sources are combined into one response with references. The listed uses are literature reviews, market and competitor analyses, due diligence, and detailed comparisons that one search can't cover. His cold brew question falls under market and competitor analysis.